**Code review: agent creation inside a request handler (Claude Managed Agents, Java SDK)**

*Change under review:* a handler that, on every incoming request, calls `client.beta().agents().create` and then immediately calls `client.beta().sessions().create` with the new agent. Both calls are in the beta namespace of the Anthropic Java SDK.

**What is right.** The order of the two calls is correct. A session cannot be started without an existing agent, so agent creation has to come first.

**What needs to change.** "First" does not mean "on every request." Agents in Managed Agents are persistent objects. Create the agent one time, keep the ID that comes back, and hand that same ID to each later `client.beta().sessions().create` call. Please take `agents().create` out of the request path. In production that call belongs in setup.

**How the handler should refer to the agent.** The session builder accepts two ways of naming it. One is the plain ID, as in `.agent(agent.id())`; in the handler, that value would be the ID saved during setup. The other is the typed form, `BetaManagedAgentsAgentParams.builder()...build()`.

**A suggestion beyond the minimum fix.** Creating agents from Java code is meant for cases where they must be provisioned programmatically, and nothing in this change suggests that need. The recommended route is to describe the agent and its environment in files kept under version control and sync them with `ant apply`, a command of the Anthropic CLI. The handler would then keep only the session call and the stored agent ID.

*Verdict:* changes requested.